**`BetaManagedAgentsStreamSessionThreadEvents`**

`BetaManagedAgentsStreamSessionThreadEvents` is the return type of Stream Session Thread Events (`GET /v1/sessions/{session_id}/threads/{thread_id}/stream`), a beta Managed Agents endpoint in the Claude API. It represents a server-sent event in a single thread's stream. The type is a union of 44 event types. Three of them are `BetaManagedAgentsUserMessageEvent`, `BetaManagedAgentsUserInterruptEvent` and `BetaManagedAgentsUserToolConfirmationEvent`, and there are 41 more.